**Q: Could someone walk me through a single turn in the Eva insurance demo, from the customer pressing enter to Claude's reply showing up? Python, Streamlit.**

In Anthropic's customer support example, one turn is this block, where `chatbot` is the `ChatBot` instance that calls the Claude API:

```python
if user_msg := st.chat_input("Type your message here..."):
    st.chat_message("user").markdown(user_msg)

    with st.chat_message("assistant"):
        with st.spinner("Eva is thinking..."):
            response_placeholder = st.empty()
            full_response = chatbot.process_user_input(user_msg)
            response_placeholder.markdown(full_response)
```

`st.chat_input` supplies the text as `user_msg`, which is echoed as a user message. Inside the assistant message and the "Eva is thinking..." spinner, `st.empty()` creates a placeholder. `process_user_input` returns the complete reply, and `response_placeholder.markdown(full_response)` writes it into that placeholder.